**We mostly advertise on Facebook and Instagram. How much of that work could I hand to Windsor.ai for Paid Media in Claude?**

Facebook and Instagram fall under Meta Ads, where the plugin can create campaigns, ad sets and three kinds of ads: image, video and click-to-message. It can duplicate ad sets, and it can edit targeting, bids, schedules, ad copy, images and buttons. For spending control, it sets budgets and spend caps. Pausing, enabling and boosting posts are also on the list. Per the plugin's Claude marketplace listing, Claude asks you to confirm each change, and new campaigns, ad sets and ads start out paused or as drafts.